**Reference card: what to read from a `messages.stream()` object (Claude API, Python SDK)**

Calling `client.messages.stream(...)` in the Anthropic Python SDK gives you a stream object that supports two kinds of loop. Pick one according to how much the program must know about the content.

**Loop 1: text pieces**

`stream.text_stream` supplies the response text as it is generated. Printing with `end=""` joins the pieces, and `flush=True` puts each on screen immediately.

```python
with client.messages.stream(
    model="claude-opus-5-6",
    max_tokens=64000,
    messages=[{"role": "user", "content": "Explain how tides work"}]
) as stream:
    for text in stream.text_stream:
        print(text, end="", flush=True)
```

**Loop 2: typed events**

Claude may return text, thinking blocks or tool use. When the code has to treat these differently, iterate over the stream object itself with `for event in stream:` and inspect each event. An event's own kind is in `event.type`. A delta is one increment of a block's content.

| `event.type` | Field that names the kind | Value | What to do |
|---|---|---|---|
| `content_block_start` | `event.content_block.type` | `"thinking"` | Print a header such as `[Thinking...]` |
| `content_block_start` | `event.content_block.type` | `"text"` | Print a header such as `[Response:]` |
| `content_block_delta` | `event.delta.type` | `"thinking_delta"` | Read `event.delta.thinking` |
| `content_block_delta` | `event.delta.type` | `"text_delta"` | Read `event.delta.text` |

Two patterns make the table easy to remember. Start events describe the block through `content_block`, so they are the place to print a label. Delta events describe the increment through `delta`, and the payload field matches the first word of the delta's type: `text_delta` holds `text`, and `thinking_delta` holds `thinking`.